Issuing a fresh credential at a regional newspaper takes an administrator's time, so the developer of its Claude activity report wants to know when a rejected one can be rescued instead.

A 401 `authentication_error` from the Claude Platform Compliance API means that the Compliance Access Key or Admin API key doesn't authenticate. Only one case is saved by switching the key back on: a key that was merely disabled can be re-enabled. Three cases require a new key:

- **Deleted.** A deleted key cannot be restored.
- **Expired.** `API key has expired.` means a Console Admin API key passed its expiration date.
- **Wrong stored secret.** The full secret is shown only once, so a bad saved copy can't be replaced by viewing it again.

For `API key is invalid.`, compare what the client sends with the stored secret first. A new key is needed when the stored copy itself is wrong.